**Formula for `remaining` after client-side compaction?**

Take `total` and subtract the token usage of every message you have removed from the history so far. With a 128,000-token budget and 45,000 tokens of removed messages, `remaining` comes to 83,000. In Python:

```python
tokens_spent_so_far = 45000  # usage of all removed messages

output_config = {
    "task_budget": {
        "type": "tokens",
        "total": 128000,
        "remaining": 128000 - tokens_spent_so_far,
    },
}
```

The figure is cumulative, so a second compaction adds its removed messages to the first. Exclude anything still in the messages you send. You track this number yourself, because Claude API responses carry no remaining-budget field. Task budgets, Claude's advisory token allowance for an agentic loop, are in beta and need the `task-budgets-2026-03-13` header on a supported model such as `claude-opus-5-6`.